**Max page size for listing external keys? Only getting 20 back.**

The maximum is 100. Twenty is the default for the optional `limit` query parameter on the Claude API's beta List External Keys endpoint, `GET /v1/organizations/external_keys`, so that is the page size when you leave `limit` out. The parameter sets the number of results per page and accepts values from 1 to 100.

```bash
curl "https://api.anthropic.com/v1/organizations/external_keys?limit=100" \
    -H 'anthropic-version: 2026-10-21' \
    -H "Authorization: Bearer $ANTHROPIC_API_KEY"
```

An organization with more than 100 external key configs can't be listed in a single call. In that case, take the `next_page` cursor from the response and pass it as the `page` query parameter to get the following batch.